**Q: This surprised me: I heard the compliance agents at Anthropic weren't made by engineers at all. Did I hear that correctly, and why isn't that a security problem?**

You heard correctly. Deputy CISO Jason Clinton says non-engineers built Anthropic's Governance, Risk, and Compliance (GRC) agents, using Claude Code on an internal platform for hosting business apps. His CISO's guide to agentic AI lists understanding who built agents and why as a lesson from running them. Clinton argues that people route around security because the sanctioned path is slow, and that this is the origin of most shadow adoption, meaning unapproved use with zero telemetry and generally no off switch. In his words, "A compliance analyst who can build the tool they need, where you can see it, isn't shadow adoption."